# How much Claude Code's error, plugin and skill events disclose

Claude Code exports events through OpenTelemetry (OTel) when telemetry is enabled. Several of them withhold names by default, and they do it in different ways.

**Omitted attributes.** On `claude_code.plugin_installed`, a plugin from a third-party marketplace arrives without `plugin.name`, `plugin.version` or `marketplace.name`. Setting `OTEL_LOG_TOOL_DETAILS=1` adds them, and the version appears only when the marketplace entry declares one.

**The `"third-party"` substitute.** On `claude_code.plugin_loaded`, a plugin outside the official marketplace and the built-in bundle reports `"third-party"` as both `plugin.name` and `marketplace.name`, unless `OTEL_LOG_TOOL_DETAILS=1`. The `plugin.version` attribute needs two conditions: the name is not redacted, and the plugin manifest declares a version. Redacted plugins can still be told apart through `plugin_id_hash`, a deterministic hash of the plugin name and marketplace that goes only to your configured exporter. With it you can count distinct third-party plugins across a fleet without recording their names.

**The `"custom_skill"` placeholder.** On `claude_code.skill_activated`, user-defined skills and skills from third-party plugins report `skill.name` as `"custom_skill"` unless `OTEL_LOG_TOOL_DETAILS=1`. For a skill provided by a plugin, the owning `plugin.name` and `marketplace.name` appear when that variable is set or when the plugin comes from an official marketplace.

**Content that is never sent.** `claude_code.internal_error`, logged when Claude Code catches an unexpected internal error, describes the error with two attributes. `error_name` holds the class, such as `"TypeError"` or `"SyntaxError"`, and `error_code` holds a Node.js errno code such as `"ENOENT"` when the error has one. The error message and the stack trace are never included.